Early in a session, a freight-quoting assistant on Claude Opus 5.6 was told to show prices in euros. The customer later switches to pounds, and the developer's code deletes the euro instruction from the history to avoid a contradiction. Cache hits drop, and some requests are rejected.

The euro instruction is a mid-conversation system message, a `role: "system"` entry in the Messages API's `messages` array. Editing or removing one that was already sent invalidates the prompt cache from that position onward. On models with preserved thinking, every later thinking block is invalidated too, and the request can get a 400 error. Leave the old message intact and append a new one after the latest user turn:

```json
{ "role": "system", "content": "From now on, quote prices in pounds instead of euros." }
```

Everything earlier stays unchanged, so a cached prefix still matches.